**Baselines across Claude models and effort levels are done. When do I add a second model, and how do I ship the winner?**

Check your score-versus-spend curve for a gap that changing effort can't close. Only then add the multimodel strategy that suits the work: an advisor, where a smaller model escalates hard decisions, or an orchestrator, where a frontier model delegates bulk work. Re-run your test suite on the new configuration.

For rollout, run the winning setup in shadow on a slice of traffic before you cut over. Leave the suite running afterward, since cost and quality numbers drift as Claude models and prices change.